An ID like `fdrl_01SDCCSbTxrXDpWc1phhtcfK`, with its `fdrl_` prefix, appears in the Claude API as the `id` of a federation rule. In the sample response, the same object carries `issuer_id` and `issuer_name`, a `name` and `description`, `oauth_scope`, `token_lifetime_seconds`, and the nested objects `attributes`, `match` and `target`. Its `type` value is `federation_rule`. Objects of this kind fill the `data` array returned by List Federation Rules, `GET /v1/organizations/federation_rules`.